**I've been told our Claude Tag workspace uses a restricted runner pool. I assumed Terraform leaves settings I don't mention alone, so can I skip `environment_id`?**

You can't. A direct API request leaves an omitted setting unchanged, but Terraform clears an omitted `environment_id`, and an apply that would clear a restricted pool's ID fails with `runner_pool_restricted`.

Set `environment_id` in the resource's `settings` to the pool's ID, which starts with `ccpool_`. To find it, read `settings.environment_id` from the `anthropic_beta_claude_tag_slack_workspace` data source. The same rule covers channels: a channel that stores a restricted pool needs the ID too, and the `anthropic_beta_claude_tag_slack_channel` data source returns it in the same attribute. The Claude Tag API is a beta open to Claude Enterprise organizations only.